`ownedSession()`, the session ownership check in `src/lib/client.ts` of the road trip planner quickstart (anthropics/claude-quickstarts), leads to two kinds of response when an ID fails it. The stream, chat and interrupt routes answer with HTTP 403. The `/api/session` route behaves differently: it starts a new trip instead of returning someone else's events. An ID fails when it does not resolve, was not created on the quickstart's planner agent, or is no longer live. The README advises keeping this function in the path of anything that takes a session ID from a client.